**Building a two-command admin tool for Claude Managed Agents agents in Go**

An operator who looks after several agents wants to type `agentctl history <agent-id>` or `agentctl archive <agent-id>`. Both commands need nothing but the agent's ID, and both map onto beta calls under `client.Beta` in the Anthropic Go SDK.

```go
client := anthropic.NewClient()
ctx := context.Background()
command, agentID := os.Args[1], os.Args[2]

switch command {
case "history":
    iter := client.Beta.Agents.Versions.ListAutoPaging(ctx, agentID, anthropic.BetaAgentVersionListParams{})
    for iter.Next() {
        version := iter.Current()
        fmt.Printf("Version %d: %s\n", version.Version, version.UpdatedAt.Format(time.RFC3339))
    }
    if err := iter.Err(); err != nil {
        panic(err)
    }
case "archive":
    _, err := client.Beta.Agents.Archive(ctx, agentID, anthropic.BetaAgentArchiveParams{})
    if err != nil {
        panic(err)
    }
}
```

The `history` branch goes through `Versions`, the sub-resource that exposes an agent's version history. `ListAutoPaging` accepts the ID and an empty params struct, and its iterator covers every version with no paging code in the tool. Each printed line pairs the integer version number with `UpdatedAt`, the time that version was last updated, in RFC 3339 format.

In the `archive` branch, only success matters to the operator. The returned result goes to the blank identifier and `err` is checked.

Although both params structs are empty here, they are different types, because every method has its own. Later commands would follow the same pattern, with the struct always in last position:

| Method under `client.Beta` | Params type |
|---|---|
| `Agents.Versions.ListAutoPaging` | `anthropic.BetaAgentVersionListParams` |
| `Agents.Archive` | `anthropic.BetaAgentArchiveParams` |
| `Agents.Update` | `anthropic.BetaAgentUpdateParams` |
| `Sessions.Events.Send` | `anthropic.BetaSessionEventSendParams` |